**Custom content: one text block equals one chunk**

Custom content is the document type in Claude's citations feature that leaves chunking to the developer. A chunk is the smallest unit of text that Claude can cite. With custom content, the Claude API performs no further splitting, so every text block supplied in the document counts as exactly one chunk. A block holding three sentences is cited as a whole, and a block holding three words is cited as those three words. This is how a developer sets citation granularity directly.